Claude Platform's Usage and Cost Analytics API returns figures for the organization as a whole, not for any single application inside it. Before a developer treats those figures as one application's spend, two plausibility tests apply. The models in the report should be the models that the application's code calls, and the token volume should be of a believable order of magnitude for that code. When either test fails, the measured numbers are reconciled against an estimate made from reading the code, and the reads are narrowed to the application where that is possible.